**Q: Our Claude Code spend swings a lot depending on how hard people crank the effort level. Is there any way for an admin to put a limit on that?**

Yes. Anthropic's Claude Code changelog announced a new setting, `maxEffortLevel`, that lets admins cap the effort level in Claude Code. The stated purpose matches your problem: admins can keep spend predictable by fixing the highest effort level that people can run at.

You add `maxEffortLevel` to your Claude Code settings, either at the top level or for a particular model under `modelSettings`. The cap holds on every provider, including Amazon Bedrock, Google Cloud, and Microsoft Foundry. Users keep the option of choosing a lower effort level than the one you set.